A forestry mapping firm's verifier stores any response whose path contains `/tile/` and writes it to a cache service that several teams read with different keys. The rule is too broad, and the location is wrong.

In the Access Transparency transparency log (beta, Compliance API), tiles hold Merkle hashes and entry bundles hold leaf bytes. Only full tiles and full entry bundles never change. They arrive with `Cache-Control: private, max-age=604800, immutable`. Partial tiles share the same path prefix but are served `private, no-store`, like everything else, so decide by header and not by URL.

Even the immutable responses may be cached only by the client that requested them. `Cache-Control` always includes `private` on these endpoints, and responses carry `Vary: x-api-key`. Do not put a shared cache in front of them; give the verifier a cache of its own instead.